# Worked example: a spindle failure that is still down

The claude-for-manufacturing plugin, in Anthropic's claude-plugins-official repository, defines a downtime record contract (version 3). It fixes the shape of the record that the skill `breakdown-diagnosis` hands to the skill `daily-production-report`. The contract's sample record describes a spindle failure that has been diagnosed while the technician has not yet finished. These are selected lines from it:

```yaml
contract_version: 3
asset_id: HAAS-VF4-02
started_at: 2026-09-08T09:12:00-04:00
ended_at: null
duration_minutes: null
source_system: breakdown_diagnosis
leading_cause: "Spindle bearing failure, accelerated by coupling misalignment"
leading_cause_confidence: medium
safety_flagged: false
safety_reason: "none of the safety triggers shown"
diagnosis_state: advisory
technician_step: pending
```

**Step 1: file it.** The report appends the record as a `downtime_events` row.

**Step 2: place it.** A null `ended_at` means the machine has not come back up, so this stoppage opens the exceptions section. The general rule for a record with both `ended_at` and `duration_minutes` null also applies: list it as ongoing under exceptions, leave it out of the ranking by minutes, and tell the reader that it was left out.

**Step 3: price it.** The stoppage is shown as "unpriced so far" and is not counted as zero minutes.

**Step 4: attribute the cause.** The bearing failure appears with its `medium` confidence and its `advisory` state. An advisory diagnosis is always presented as a proposed cause and never as the established reason for the stoppage.

**Step 5: state the technician's status.** The field `technician_step` records whether a technician has confirmed the cause. Whenever it is `pending` or `skipped`, the value is named beside the cause, in the report and on the dashboard. Here the reader sees `pending`, meaning the chain has paused and is waiting for the technician.